Sending `fallbacks` does not ensure that fallback models run when the request belongs to a Claude Opus 5.6 or Claude Sonnet 5.6 message thread. On a thread with either model, the Claude API might skip the server-side fallback models, raise no error, and return the refusal. A message thread is the beta Messages API feature (header `message-threads-2026-08-12`) enabled by the `thread` request field, which keeps the conversation on the server. To get the fallback models tried, omit `thread` and send the full conversation. Where a tool runner uses a thread, switch the thread off.